**Q: Reviewing our advisor tool config for cost. Besides output caps, what should I look at?**

Check `caching` and effort. In the Claude API's advisor tool (beta), a lower-cost executor model consults a higher-intelligence advisor model. Enable `caching` only for conversations where you expect three or more advisor calls, and leave it off where one or two consults are likely.

Effort affects how often consults happen: lower effort can make the executor call the advisor less frequently. Test this on the models and workload you actually run, comparing effort levels both with the advisor and without it. If a change in effort moves your expected consult count below three, revisit the `caching` decision as well.